**Trace ID scope in Claude Managed Agents sessions**

A trace ID identifies one OpenTelemetry trace, the full record of one request through your system. It doesn't necessarily cover a whole Claude Managed Agents session, whose spans can be in several traces. Sending a later request to the session from a new root trace is one way this happens. A session can also have several threads when multiagent orchestration is on. Use `anthropic.session.id` to group a full session across traces, or `gen_ai.conversation.id` to group one thread.